**Q: I've been asked to lead the meeting where we look back on the sprint. How should it be structured?**

That meeting is a retrospective, and the stakeholder-update skill in Anthropic's product-management plugin breaks it into five steps. You set the stage by reminding the team of the goal and creating psychological safety, meaning that people feel safe being honest. Next you gather data on what went well, what did not go well, and what was confusing. The third step generates insights by identifying patterns and root causes. In the fourth, the team decides on actions, picking 1-3 specific improvements to try next sprint. You close by thanking people for their honest feedback.